**I won't need the re:Invent 2025 coding agent demo for a while. Do I have to run `cdk destroy` to stop paying for compute?**

No. `cdk destroy` belongs to the full cleanup, which deletes all data. For a pause, the infrastructure README of Anthropic's archived riv2025-long-horizon-coding-agent-demo repository describes a temporary cleanup that keeps the data: scale the ECS service, normally always on with a desired count of 1, down to zero.

```bash
aws ecs update-service \
  --cluster <ClusterName> \
  --service <ServiceName> \
  --desired-count 0
```

This stops spending on compute. Fill in the placeholders with your cluster and service names, which CDK prints after deployment as the `EcsClusterName` and `EcsServiceName` outputs.